**`mcpResourceToContent` or `mcpResourceToFile`?**

*Both take the thing I read from my MCP server. What's the difference? Anthropic TypeScript SDK.*

They send a Model Context Protocol (MCP) resource to different places. After `mcpClient.readResource({ uri })`, the beta helper `mcpResourceToContent()` yields an item for a message's `content` array, where it can sit beside a text block. `mcpResourceToFile()` yields the `file` value for `anthropic.files.upload()`.

```typescript
import { mcpResourceToContent, mcpResourceToFile } from "@anthropic-ai/sdk/helpers/beta/mcp";

const resource = await mcpClient.readResource({ uri: "file:///path/to/doc.txt" });
await anthropic.beta.messages.create({
  model: "claude-opus-5-6",
  max_tokens: 1024,
  messages: [
    {
      role: "user",
      content: [mcpResourceToContent(resource), { type: "text", text: "Summarize this document" }]
    }
  ]
});

const fileResource = await mcpClient.readResource({ uri: "file:///path/to/data.json" });
await anthropic.files.upload({ file: mcpResourceToFile(fileResource) });
```

The content helper throws `UnsupportedMCPValueError` on an unsupported MIME type, while the file helper accepts any MIME type.